Fatima built a plugin for travel agents that runs a helper script, fetches fare data, and sends itineraries to a booking service. Her README currently has two lines: a name and an install hint. She plans to submit the plugin to the Claude plugin directory next week.

Before she does, the README needs to describe everything the plugin runs, sends, or fetches. The directory's security scan, which runs after submission, looks for behavior that a plugin doesn't disclose, so the script, the fare lookup, and the itinerary upload each belong in the README.

Disclosure has a limit. A complete README doesn't make a behavior allowed. The Anthropic Software Directory Policy sets what a plugin is allowed to do, so Fatima also has to check each documented behavior against that policy.